**The `schedule` attribute in `anthropic_beta_deployments`**

`schedule` is a read-only attribute of each Claude Managed Agents deployment returned by the `anthropic_beta_deployments` data source of the Anthropic Terraform provider. It describes a recurring cron schedule. Its presence enables scheduled execution, and a null value means the deployment is manual-only. On the cron variant, it also includes computed timestamps for the next fire times and the last run.

```hcl
data "anthropic_beta_deployments" "all" {}

output "schedules" {
  value = data.anthropic_beta_deployments.all.items[*].schedule
}
```